**How the Google Cloud client finds a project ID**

A client built with no project argument can still end up with a project ID. On Claude Models on Google Cloud (Anthropic managed), the beta SDK client's last resort is Application Default Credentials: it takes the project that they report, if that type of credential includes one. The general `GOOGLE_CLOUD_PROJECT` variable outranks this fallback. When both environment variables are set and name different projects, the one that takes effect is `ANTHROPIC_GOOGLE_CLOUD_PROJECT`, which is checked ahead of `GOOGLE_CLOUD_PROJECT`.